**Q: Plugin marketplace list response: bare array or wrapped?**

Wrapped. A 200 response from `GET /v1/organizations/plugin_marketplaces`, the List Plugin Marketplaces endpoint of the Claude Plugins API (beta), is a JSON object with two top-level fields. `data` is an array of plugin marketplace objects, ordered newest first. `next_page` is either a pagination token string, such as `page_MjAyNi0wOS0xNlQxNDowNTowOVo`, or null.

Your parser should loop over `data` for the marketplaces and type `next_page` as a nullable string. When it holds a token, you send that token as the `page` query parameter to get the following page. Only Claude Enterprise organizations can use the Plugins API; Claude Console organizations and those with HIPAA readiness enabled cannot.